**BixBench: what does it test?**

*Saw the name in a list of science benchmarks. Is it another knowledge quiz?*

It tests analyzing data, not expert knowledge. BixBench is one of four science benchmarks, meaning standard tests for AI models, described in AI Fluency for Scientists (beta) on Claude Academy. The model has to run over 50 real biology data analyses and then answer nearly 300 questions about the results. Expert knowledge is what a different benchmark in the same group tests, GPQA. If your question is how a model handles biology data analysis, BixBench is the one of the four aimed at that, and its score covers only what it tests.